After moving a support-ticket agent to Claude Opus 5.5, a developer finds that the notes between tool calls no longer show as text, and the chat window looks frozen during long tasks.

The notes are progress updates, which come back as thinking blocks that are empty by default. A Messages API display setting, in beta on select models, fills them in. It takes two things: `thinking.display` set to `"updates"` and the required beta header `thinking-display-updates-2026-08-18`. The Python SDK sends the beta through `betas`:

```python
response = client.beta.messages.create(
    model="claude-opus-5-5",
    max_tokens=16000,
    thinking={"type": "adaptive", "display": "updates"},
    betas=["thinking-display-updates-2026-08-18"],
    tools=tools,
    messages=messages,
)
for block in response.content:
    if block.type == "thinking" and block.thinking:
        print(f"Update: {block.thinking}")
```

Reasoning blocks remain empty under this value, so the loop prints status notes only.